The preserved-thinking check on the Claude API ties thinking blocks to the conversation that produced them, and where it is enforced it rejects a request with an invalid history edit by default. A developer can opt into dropping the failing blocks instead. That option needs a beta header, and so does the response's list of dropped blocks. Dropped blocks are unbilled, yet the session can still cost more because the model may think again to rebuild them.